Windows sessions with many plugins could fail to start under the Claude Agent SDK for TypeScript, because the launch command line grew with the plugin count. Release 0.3.261 fixed those failures by adding a way to pass `plugins` through stdin, which keeps the command line from lengthening as plugins are added. The setting that selects this delivery is `pluginDelivery`, with the value `'initialize'`:

```ts
pluginDelivery: 'initialize'
```